**Repeated job ID: a label, not a trust signal**

A repeated job ID in a late result can help Claude tell which of several running calls the output belongs to. That is its role with async tools on the Claude Messages API, where a late result is the `tool_result` block sent after a call's first `status: "running"` answer. The ID doesn't change what the block is. A late result remains tool output, and the application handles it as untrusted whether or not the ID appears.